`inbox` is the component of the Instagram plugin for Claude that reads, triages and answers Instagram DMs (direct messages) and comments. With the plugin's Instagram connector signed in, it lists the conversations and comments waiting for an answer and drafts replies. It sends only the replies that the user approves.